**Legacy ZDR org on Claude Platform. Extra steps when attaching a CMEK key?**

Two of them. In an organization with legacy zero data retention (Legacy ZDR), attaching a customer-managed encryption key (CMEK) to a workspace on the Claude Console's Data retention page differs at these points:

- After you pick the workspace in the top dropdown, select **Standard data retention**. That makes the **Encryption key** setting appear so you can choose the key.
- After you click **Save**, click **Accept** on the data retention terms.

The regular attach flow also has you select the checkbox confirming that you read the CMEK documentation and click **Confirm**. Attaching is permanent, so the key can't be removed from the workspace or replaced afterward.